**How to change a setting on a Docker Compose deployment of self-hosted Claude Managed Agents**

These steps change a server setting and confirm that the change took effect. The example raises log detail by setting `logging.level` to `debug`.

1. **Look up the key.** The release archive has `cma-server.example.yaml` in its top directory, with annotations for the commonly used keys. If the server refuses a setting that Anthropic's self-hosted documentation shows, upgrade the server.

2. **Edit the settings file.** On Compose, this is `compose.config.yaml`, next to `docker-compose.yml` in the extracted archive. A dot in a key marks one level of YAML nesting, so `logging.level` is the `level` key under `logging`:

```yaml
logging:
  level: debug
```

3. **Restart the server.** Run this from the directory that contains the file:

```bash
docker compose restart cma-server
```

4. **Confirm that it is healthy.** The restart command reports success even when the server fails to come up, so its result proves nothing. Look for `healthy` in the output of this command:

```bash
docker compose ps cma-server
```

It can be tempting to skip the file and use the setting's environment variable. Variable names follow a pattern: `CMA_`, then the key in capitals, with each dot replaced by two underscores, which gives `CMA_LOGGING__LEVEL` here. In the Compose stack, leave that route alone for settings that belong in the file, unless Anthropic's documentation tells you to set the variable. When the file depends on such a setting, `docker compose up` can fail, and the server stays down.